A field inspection app stores site photos, PDF reports, and sensor datasets with Anthropic and points to them by ID. The developer wants to try different Claude models for different jobs and wonders whether the stored files will still be usable after a switch.

With the Claude Files API, the answer depends on the file type. Referring to a `file_id` (the unique ID returned at upload) in a Messages request is supported on all models that support the given type of file.

Images are supported on all current Claude models, so the site photos can be referenced whichever current model the app picks. PDFs have their own model support, documented with the PDF feature, and other file types used with the code execution tool follow the model support documented for that tool. The developer checks those before routing reports or datasets to another model.